**Is Kubernetes a requirement for Workload Identity Federation? We don't run any clusters, just cloud workloads, CI workflows and Okta.**

Kubernetes isn't required. Workload Identity Federation authenticates a workload to the Claude API with a short-lived OpenID Connect token from an identity provider you already operate. On AWS, that can be an STS web identity token. Google Cloud workloads present Google-signed identity tokens from the metadata server. With Microsoft Entra ID, Managed Identity supplies the token through the Azure Instance Metadata Service (IMDS). CI workflows on GitHub Actions use the Actions OIDC token, and Okta service applications use the client-credentials flow. This applies to calling the Claude API directly. A cloud platform's own Claude endpoint takes that platform's credentials instead.